`deletion_protection` is the only optional argument of the `anthropic_beta_rbac_group` resource in the Anthropic Terraform provider. It is a Boolean and defaults to `true`. While it is on, Terraform refuses to destroy or replace the RBAC (role-based access control) group, because either action deletes the group. Removing or replacing the group takes two steps: set `deletion_protection` to `false` and apply that change first, then carry out the destroy or replacement.

```terraform
resource "anthropic_beta_rbac_group" "example_beta_rbac_group" {
  name                = "Engineering"
  deletion_protection = false
}
```